The terminal, the IDE (integrated development environment), Slack and the web are the four places from which Anthropic says enterprise teams can give Claude coding instructions in natural language. The work named is building, debugging and shipping. The product that takes these natural-language instructions across all four places is Claude Code.